`user.interrupt` affects an advisor consultation in Claude Managed Agents (beta) differently depending on its target. During a consultation, in which the primary thread asks its advisor model for guidance, a session-level interrupt terminates the advisor thread with no advice delivered. An interrupt carrying the advisor thread's `session_thread_id` abandons only that consultation. A failed or interrupted consultation never fails the agent's turn: the agent continues after a generic notice that the consultation failed. Amazon Bedrock doesn't offer advisor models.